**Breaking out of the loop won't cancel a started call**

Your code leaves its loop over the tool runner, yet the browser or desktop action still takes place, and Claude never reads its result. A response cut off at `max_tokens` has the same effect on a call already begun. Both cases belong to early start, an opt-in for the beta browser and computer toolsets in the Python and TypeScript SDKs; the default runs calls after the response ends. It is enabled by `stream=True` with `run_tools_eagerly=True` (TypeScript: `stream: true`, `runToolsEagerly: true`).